# Two Python entry points for memory, side by side

Giving Claude a memory directory always involves the same two parts: the memory tool in the request's `tools` array, and client-side code that handles each memory command and rejects paths outside `/memories`. The Python SDK offers two ways to arrange them. The memory tool is available on all Claude 4 and later models.

**Option A: a direct Messages call.**

```python
import anthropic

client = anthropic.Anthropic()
message = client.messages.create(
    model="claude-opus-5-6",
    max_tokens=2048,
    messages=[{"role": "user", "content": "Continue the migration notes."}],
    tools=[{"type": "memory_20250818", "name": "memory"}],
)
print(message)
```

The dictionary in `tools` is the complete configuration. Its `name` must be exactly `memory`, and it carries no input schema because the tool comes from Anthropic. This call covers only the first part; the application still has to run the operation Claude asks for and send back the result.

**Option B: the tool runner with a local-file handler.**

```python
import anthropic
from anthropic.tools import BetaLocalFilesystemMemoryTool

client = anthropic.Anthropic()
memory = BetaLocalFilesystemMemoryTool(base_path="./memory")
runner = client.beta.messages.tool_runner(
    model="claude-opus-5-6",
    max_tokens=1024,
    messages=[{"role": "user", "content": "Continue the migration notes."}],
    tools=[memory],
)
final_message = runner.until_done()
```

Here `tools` holds the handler object, built with `base_path="./memory"`, and `until_done()` returns the final message after the loop finishes.

**The difference in namespace.** Option A goes through `client.messages`, while option B goes through `client.beta.messages`. The helper classes and the tool runner are part of the SDK's beta namespace, yet the memory tool itself requires no beta header.

Option A fits an application that writes its own loop and handler. Option B fits one where files on the local disk are the intended storage.